A neuroscientist attaches a spreadsheet to a chat, but the analysis code running on the lab's shared Mac can't use it. The same kind of attachment worked yesterday when the code ran elsewhere.

In Claude Science, the files Claude can use depend on where the code runs. In Anthropic's cloud, the default, Claude can use only the files attached to the chat. On your own computer, it can use attached files and folders you add. On a server, lab machine, or cluster, it can use files in folders you name as well as attached files.

That last case has one exception, which explains her problem: attachments aren't available on a Mac connected with remote control, the recommended way to connect such a machine. Her lab Mac is connected that way, so the spreadsheet needs to be in one of the folders she named.